**Q: Quickest Drive API call to see who I'm signed in as and my storage quota?**

Call `GET /about`. In the Google Drive API v3, that endpoint returns the current user, the storage quota, and the import and export formats that Drive supports. The endpoint reference of the google-drive-api skill, which belongs to the google-drive plugin in anthropics/claude-tag-plugins, suggests this field selection:

```
GET https://www.googleapis.com/drive/v3/about?fields=user,storageQuota,exportFormats,importFormats
```

Here `user` identifies the account, `storageQuota` covers storage, and `exportFormats` and `importFormats` describe the supported conversions. The `fields=` parameter picks which response fields come back, so `fields=user,storageQuota` is enough if the formats don't interest you.